A law firm's provisioning service sets up Claude in each new matter's Slack channel. It paces its calls carefully, yet a setup request occasionally returns `429`. The service then sleeps a hard-coded five seconds, a number someone guessed.

The Claude Tag API, which manages Claude Tag in Slack and is a beta for Claude Enterprise organizations, has more than one cause for this status. Besides the organization's own read and change budgets, a request to set up a channel can get `429` because of Slack's rate limits. Staying inside the API's budgets does not rule that out.

The handling is the same for any `429`. Read the `retry-after` response header, which gives a number of seconds, wait that long, and send the request again. The service can drop its fixed delay and use the header's value.